**Worked example: a first week on Claude Fable 5.1**

A developer switches a research-and-coding agent from Claude Fable 5 to Claude Fable 5.1 and leaves the prompts untouched. That is a reasonable start, since existing Claude Fable 5 prompts should perform well on the newer model without changes. A few behavioral differences remain, and she handles each one as its symptom appears.

Her first job is to repeat the effort tests. She had results for each effort level on Claude Fable 5, but level names don't map to the same amount of thinking across models, so she runs the comparison again.

The new runs reveal behavior specific to both ends of the range. With effort at `low`, Claude Fable 5.1 answers some questions from memory, because it calls search and retrieval tools less often at that level. With `xhigh` or `max`, a long report takes a long time and one run hits `max_tokens`, because Claude Fable 5.1 can think longer before writing a long deliverable at those levels.

Later, requests begin failing with `bound to a different conversation`. Her harness has been editing earlier turns between requests. She changes it to keep the history append-only, adding new messages and leaving old ones unchanged.

Near the end of the week, an ordinary coding request returns `stop_reason: "refusal"`. Claude Fable 5.1 runs safety classifiers, and benign coding requests can be caught as false positives. She updates the agent to check for that stop reason on each response.